**Q: My prototype leans on Agent Skills and code execution, but procurement will only approve purchases made through our AWS account. Do I have to give those features up?**

You can keep them. Claude Platform on AWS makes the full Anthropic platform reachable from an AWS account, and that covers the Messages API, Agent Skills, code execution and beta features. New features typically land there the same day as on the first-party Claude API, although some feature limitations apply.

Before procurement signs off, make sure they understand who runs the service. Claude Platform on AWS is operated by Anthropic, and the Claude models run on Anthropic-managed infrastructure. Amazon Bedrock, the other way to use Claude through AWS, is arranged differently: on Bedrock, AWS operates the inference stack.